**Q: Anthropic's own cookbook leaves the calculator tool's description blank, so I assume empty descriptions are fine when the name is obvious?**

That reading is mistaken. In the Claude Cookbook "Tool evaluation" notebook (Python, September 10, 2025), the calculator has two empty descriptions, and the code comments mark both as unhelpful:

```python
"description": "",  # An unhelpful tool description.
```

```python
"description": "",  # An unhelpful schema description.
```

The first is the description of the tool as a whole, and the second belongs to its `expression` parameter. The notebook asks the agent for feedback on each tool, and in the sample run the feedback on the compound interest task said that `expression` lacked a description of the supported syntax. In that task the agent had first tried `^` for exponentiation, received an error, and then switched to Python's `**`.